Replies from an email assistant keep going to customers whose requests a colleague already picked up, and a customer success lead wants the assistant to know what the team is doing before it drafts anything. Anthropic's September 2025 article on the Claude Agent SDK sketches an illustrative email agent with this need. Through MCP servers, which are pre-built integrations using the Model Context Protocol, the agent can search Slack messages to understand team context. It can also check Asana tasks to see whether someone has already been assigned to a customer request. The agent calls example tools like `search_slack_messages` or `get_asana_tasks`, and MCP handles the rest; the article says these integrations work out of the box. Anthropic adds that the growing MCP ecosystem lets developers add capabilities quickly as pre-built integrations become available, leaving them free to focus on agent behavior.